**Up to 2s faster startup with slow MCP servers in Claude Code**

Up to 2s is the gain Anthropic's changelog gives for SDK and headless sessions that use slow MCP servers. It comes from letting the MCP pre-wait run alongside startup, where it formerly blocked before the first turn. A second change addresses rare pre-response stream stalls: one streaming retry replaces the earlier fallback to a slower non-streaming request. Claude Code 2.1.144 is the release that introduced both.